**Clarity and specificity in plugin-dev's system prompt design guide**

Plugin-dev's system prompt design guide, `system-prompt-design.md` in the agent-development skill, tells authors of Claude Code plugin agents to be specific, not vague. It illustrates the rule with three pairs, each setting a precise instruction beside the loose version it should replace. The pairs cover a security check, the location of findings and severity ratings:

```
✅ Check for SQL injection by examining all database queries for parameterization
❌ Look for security issues

✅ Provide file:line references for each finding
❌ Show where issues are

✅ Categorize as critical (security), major (bugs), or minor (style)
❌ Rate the severity of issues
```